How long does each request to Claude take? A developer of a veterinary clinic's appointment-reminder service, written in Ruby, has been answering that by subtracting `Time.now` values and writing the result to a log file. He wants a standard record of each call.

OpenTelemetry tracing with the Anthropic Ruby SDK fits this goal. It records calls as spans, which are timed records of single operations. The application loads two libraries for it, the Anthropic SDK and the OpenTelemetry SDK:

```ruby
require "anthropic"
require "opentelemetry/sdk"
```

The setup code that follows uses `OpenTelemetry::SDK.configure` to register a tracer provider and `Anthropic::Client.new` to create the Claude API client. The tracer provider has to be registered before the first call that should be traced, so both `require` lines go at the top of the setup file.